**`onMounted` and `onUnmounted` in the Zoom plugin's Vue 3 Video SDK pattern**

`onMounted` and `onUnmounted` are the Vue lifecycle hooks that bracket the Zoom Video SDK client in the Zoom plugin's Vue 3 example. The first creates the client with `ZoomVideo.createClient()`, initializes it, stores it in the `client` ref and registers event listeners. The second, when a client exists, leaves the session and then destroys the client.

```typescript
onMounted(async () => {
  const zmClient = ZoomVideo.createClient();
  await zmClient.init('en-US', 'Global', { patchJsMedia: true });
  client.value = zmClient;

  zmClient.on('user-added', updateParticipants);
  zmClient.on('user-removed', updateParticipants);
  zmClient.on('user-updated', updateParticipants);
  zmClient.on('peer-video-state-change', handleVideoChange);
});

onUnmounted(async () => {
  if (client.value) {
    await client.value.leave();
    ZoomVideo.destroyClient();
  }
});
```